Marcus, a high school history teacher, has never owned a credit card. He wants to pay for Claude to help draft lesson plans and is thinking of asking his sister to put the charge on her credit card so that he can repay her.

He does not need the workaround. Anthropic accepts both credit cards and debit cards for all Claude purchases, so Marcus can pay with his own debit card. What he cannot use is a third-party payment processor such as PayPal or Venmo, which Anthropic does not accept.

To avoid a decline, Marcus should make sure that the billing address on the debit card matches the address on file with his bank, that the address and the card's origin country are supported billing locations, and that the card has enough funds to cover the total amount of the purchase.